Devan Seamans, Head of Marketing and Technology at YMCA South Australia, described both the present and the intended future of Claude at the nonprofit in Anthropic's case study. "Claude is already proving what's possible with individual data exports," Seamans said. Looking further ahead, Seamans said the organization's future is about Claude becoming "embedded infrastructure: a core part of how we operate, report, and serve our communities."